**Q: Is there a way to cap what a single Managed Agents session on Amazon Bedrock can spend? And is there a cap if I don't set one?**

Use the optional `budget` field when you create the session with `POST /anthropic/v1/sessions` (beta API). It sets an enforced spend ceiling for that Claude Managed Agents session. If you omit `budget`, the session is uncapped.

One condition applies: every model that the session can run must have a list price. That covers the agent's own model and the model of each agent in its `multiagent` roster. If any of those models has no list price, the request fails with a 400 error. Separately, if the service does not support the field, the request fails with a 400 error that names `budget`.